**Q:** When `attachVideo()` throws in the Zoom Video SDK for Web, should I retry or give up?

**A:** That depends on `error.type`. The `safeAttachVideo` pattern in the video-rendering guide of the partner-built Zoom plugin for Claude wraps the call in try/catch and branches. `INVALID_OPERATION` means the user may have stopped video or may not be in the session, so the function returns null. `INTERNAL_ERROR` is an SDK internal error, so it waits 1000 ms and retries `attachVideo()` once.

```javascript
async function safeAttachVideo(userId, quality) {
  try {
    const element = await stream.attachVideo(userId, quality);
    return element;
  } catch (error) {
    console.error('attachVideo failed:', error);

    if (error.type === 'INVALID_OPERATION') {
      console.log('User video not available');
    } else if (error.type === 'INTERNAL_ERROR') {
      await new Promise(r => setTimeout(r, 1000));
      return stream.attachVideo(userId, quality);
    }

    return null;
  }
}
```